Streaming and thinking display are two latency levers on the Claude API. Streaming delivers a response as it is generated, and thinking display, set through the `display` field on the thinking configuration, controls what streams while the model thinks. Both work mainly on perception: they change how long a wait feels to the user more than how long it actually lasts. They belong to the group of request and display settings, which aim to shorten the wait, or the visible part of it, without changing what the model can do.